Which setting points the agents at a project? Renée, who maintains a choir's sheet-music library app, searched a sample multiagent script for a path option so she could have her unreliable tests examined.

In Claude Platform's Python orchestration mode example, which fans a task out to parallel subagents, the launch location does that job. The agents work in whichever directory the script is started from, and the command-line argument is the task text. To review her repository, Renée moves to its root and runs the script from there:

```bash
python orchestration_mode.py "Review this repository for flaky tests and propose fixes."
```

The same location is where model-written bash commands run, directly on her machine and with no sandbox. She should confirm that the directory and environment are ones she is comfortable exposing before she presses Enter.